**One queue, quick jobs and hard jobs**

A coding agent might handle two-turn fixes alongside large design tasks. Reminding its executor model to consult the advisor (Claude's advisor tool, in beta) drives up calls, including pointless ones on the quick fixes. Delaying the reminder until just before the third assistant turn lets those short jobs complete untouched; in Anthropic's Python loop that means `NUDGE_TURN = 3`. Alternatively, send it only when a task-complexity signal you already have marks the job as hard. Where the system prompt says something like "reserve the advisor for genuine uncertainty," the instructions would clash, so omit the mid-conversation nudge altogether.